**Do the chunks overlap in Claude's Python meta-summarization example?**

*I've done chunking for search before, so I assume the legal example repeats some text between neighboring pieces and breaks on paragraphs. Correct?*

It does neither. Meta-summarization splits a long document, has Claude summarize each piece, and then merges those summaries. Anthropic's Python example for legal documents does the splitting with plain string slicing:

```python
def chunk_text(text, chunk_size=20000):
    return [text[i : i + chunk_size] for i in range(0, len(text), chunk_size)]
```

The index advances by `chunk_size`, and each slice is at most `chunk_size` long, so the pieces are consecutive and non-overlapping. The unit is characters, with a default of 20,000. A 45,000-character agreement becomes three chunks of 20,000, 20,000 and 5,000 characters. Cuts land at fixed character positions, wherever those happen to fall in the text.